"Transcript" is the Enterprise Frontier Safeguards (EFS) term for a readable copy of prompts and responses. In a customer's own bucket, the customer's team can read it. It shows what Claude responded, tool calls along with their results, and user messages. User messages appear with any text that the platform, the business serving the customer with Claude, has added to them. The bucket receives Transcripts only for requests that lead to a Safety Case, a record the customer's team reviews.